A deputy general counsel at an engineering contractor is configuring an AI governance assistant and asks herself whether it will capture the company's live dealings with government, beyond the laws on the books. In Anthropic's claude-for-legal repository, the ai-governance-legal plugin's cold-start interview covers this in Part 2 under the heading "Open regulatory matters."

It asks two things. The first is "Any regulator who knows you by name?", which covers investigations, voluntary commitments and consent orders relating to AI. The second is whether there are any pending procurement requirements, with government contracts requiring AI certifications as the example. These come alongside the interview's prompts on jurisdictions, US state laws, sector rules and customer contracts, so company-specific matters become part of the regulatory footprint that the interview builds.